The `/mcp` panel in Claude Code isn't available from the Claude mobile app or the web when you drive a session over Remote Control, the feature that connects claude.ai/code or the Claude app to a session running on your own machine. This matters when a claude.ai connector needs authentication, because you can't open the panel from your phone or browser to authorize it. Instead, use a terminal on the machine where the session runs to get an authorization link, and then open that link on whichever device you have in hand.